**Q: What happens in the launch-your-agent interview if I pitch something too big, or something an agent simply can't do?**

First you get to explain. The Q1 rules of the launch-your-agent skill for Claude Managed Agents tell Claude to ask one open follow-up before any reshaping.

If the request needs something agents truly can't do, such as live phone calls or sub-second real-time reaction, Claude says so honestly and reshapes it to the nearest can-do. It is also told not to undersell what is possible, like a UI on top of the agent or gated write-actions.

For a pipeline of many jobs, the skill captures the whole pipeline but builds only stage one that day. The remaining stages go into Next directions, its list of deferred work.